An onboarding script that searches the members resource of the Claude Admin API for a way to invite a new colleague will find only `list`, `update` and `remove` there. Invitations are handled elsewhere, with their own `create`, `list` and `delete` operations. The REST path is `/v1/organizations/invites`, the `ant` CLI group is `ant beta:organization:invites`, and the Python SDK accessor is `client.beta.organization.invites`.

```bash
ant beta:organization:invites list --limit 10
```